The Claude Team plan provides greater usage per user than the Claude Pro plan. Anthropic listed this under the heading "Increased usage" when it announced the Team plan on May 1, 2024, and said it enables every teammate to significantly increase the number of chats they can have with Claude. The comparison is made per user, so the larger allowance applies to each member of the team's workspace.